An engineer's day calls for different Agent Skills than an accountant's, and each person's active Skill set should stay focused on their own work. Enterprises on Claude Platform get there by grouping Skills according to organizational role and admitting to each group nothing beyond what that role's daily workflows need. Under this approach a deployment workflow Skill goes to engineers and is left out of the finance group. These groupings are called role-based bundles.